**Q: We've never set effort on our Sonnet calls because the default is `high` anyway. Does that still hold on Claude Sonnet 5.6?**

It doesn't. The `high` default belongs to Claude Sonnet 5.5. On Claude Sonnet 5.6 (`claude-sonnet-5-6`), the default effort level is `medium`, so requests that leave effort unset run at a different level after you change models.

If your application relies on Claude Sonnet 5.5's `high` default, test several effort levels on Claude Sonnet 5.6 and then set the one you choose explicitly.

Thinking also changes with this model. On Claude Sonnet 5.6 thinking is always on, and code carried over from Claude Sonnet 5.5 that turns thinking off can break.